**Offline and live runs in the single agent loop kit, compared**

The single agent loop kit (anthropics/single-agent-loop-kit on GitHub) ships a runnable example in `examples/support-desk`, a support agent with a router and six subagents. The model it uses comes from `KIT_MODEL`, because the kit's `CLAUDE.md`, its instruction file for Claude, allows no model ids in code or docs. The file treats offline runs and live runs differently.

| | Offline run | Live run |
|---|---|---|
| Model | `KIT_MODEL=fake` | A real model, taken from `KIT_MODEL` |
| Before starting | The spending rule concerns calls to a real model | Claude states the size of the run and gets a yes, because the run spends money |
| Scores | They mean nothing; the run is for plumbing checks | They are recorded as they came out, bad ones included |
| Reporting | The pull request says the change was only checked offline | The run goes in `examples/support-desk/example-run/` |

One principle covers both columns: say what was actually run. The README has a part headed "What has run on a real model", and `CLAUDE.md` requires keeping it true.

A live run also brings in the single exception to the ban on model ids. A record of a run, meaning an example's results and its write-up, names the public model id that the numbers came from. Prices stay out of code and docs as well; they are supplied as arguments to `compare.py`.